**Identifying a linked or unlinked Microsoft Entra tenant**

The directory (tenant) ID of a Microsoft Entra tenant that was connected to or disconnected from an organization appears in the Claude Compliance API activity feed as the string `entra_tenant_id`. Linking yields an `OrgEntraTenantLinked` object of type `org_entra_tenant_linked`. Unlinking yields an `OrgEntraTenantUnlinked` object of type `org_entra_tenant_unlinked`. The field is not optional on either object. To list only the unlink events, filter the feed by type:

```
GET /v1/compliance/activities?activity_types[]=org_entra_tenant_unlinked
```